`session_id` in the `BetaManagedAgentsDeletedSession` object is a string that holds the ID of the deleted session. The Claude API returns that object from Delete Session, the beta endpoint (`DELETE /v1/sessions/{session_id}`) that permanently deletes a Managed Agents session. The object also contains an `id` string, but that field is deprecated. Code that handles the response should read `session_id` rather than `id`.